The Freshservice plugin for Claude supports three actions on three kinds of records, according to its Claude marketplace listing. The actions are browsing, creating and updating, and the records are tickets, incidents and service requests held in Freshservice. The listing says that users can do all of this "without leaving your conversation" with Claude.